# ECS or EKS: how config and credentials reach Claude apps gateway

Anthropic's AWS example for Claude apps gateway, the private endpoint that signs Claude Code developers in and relays requests to Amazon Bedrock, offers two compute tracks: Amazon ECS on Fargate and Amazon EKS. It is a working example rather than a supported production deployment. On both tracks `gateway.yaml` holds no secret values, since each credential is resolved at boot by `${VAR}` or `${file:...}` expansion. The tracks differ in delivery.

| | ECS | EKS |
|---|---|---|
| `gateway.yaml` | Copied into the image at `/etc/claude/gateway.yaml` | Mounted from a ConfigMap |
| Secrets | Environment variables from the task definition | Files mounted at `/secrets` |
| JWT key reference | `${GATEWAY_JWT_SECRET}` | `${file:/secrets/jwt-secret}` |
| OIDC secret reference | `${OIDC_CLIENT_SECRET}` | `${file:/secrets/oidc-client-secret}` |
| Database reference | `${GATEWAY_POSTGRES_URL}` | `${file:/secrets/postgres-url}` |
| Bedrock identity | Task role | IRSA role |

**If you pick ECS**, the config is part of the image build. The example bundle's Dockerfile performs the copy, and any Dockerfile of your own has to place the file at the same path.

**If you pick EKS**, decide how the Kubernetes Secrets get populated. You can source them from AWS Secrets Manager with External Secrets Operator or with the Secrets Store CSI driver's AWS provider, or create them directly using `kubectl`.

The Bedrock entry is identical either way, because `auth: {}` defers to the AWS default credential chain:

```yaml
upstreams:
  - provider: bedrock
    region: <your-region>
    auth: {}
```

Set `region` to match `$AWS_REGION`, so that it falls within the ARNs listed in the IAM policy.